**How to list a server's resource templates with MCP (protocol version 2026-07-28)**

A resource template in the Model Context Protocol (MCP) describes resources available on a server through a URI template, such as `file:///{path}`. A client discovers these templates with the `resources/templates/list` method.

1. Build a `ListResourceTemplatesRequest`. It needs `jsonrpc` set to `"2.0"`, an `id`, the method name, and `params` of type `PaginatedRequestParams`. The `params` field is required.

```json
{
  "jsonrpc": "2.0",
  "id": "list-resource-templates-example",
  "method": "resources/templates/list",
  "params": {
    "_meta": {
      "io.modelcontextprotocol/protocolVersion": "2026-07-28",
      "io.modelcontextprotocol/clientInfo": {
        "name": "ExampleClient",
        "version": "1.0.0"
      },
      "io.modelcontextprotocol/clientCapabilities": {}
    }
  }
}
```

2. Send the request from the client to the server. On success, the server answers with a `ListResourceTemplatesResultResponse`, which has `jsonrpc: "2.0"`, an `id`, and a `result` of type `ListResourceTemplatesResult`.

3. Read the templates from `result.resourceTemplates`, an array of `ResourceTemplate` objects. Three other required fields sit beside it: `resultType`, `ttlMs` and `cacheScope`. The fields `nextCursor` and `_meta` are optional, and additional keys are allowed, so the client's parser should accept a result that holds keys it does not recognize.

4. Check for `result.nextCursor`. This string represents the pagination position after the last result returned, and its presence means that more results may be available. The token is opaque, so the client keeps it as received and does not interpret its contents.